**Decision Guide: Meeting SDK, Video SDK or the REST Path**

The partner-built Zoom plugin in Anthropic's knowledge-work-plugins repository includes a Meeting SDK runbook with rules for telling whether a project has picked the right Zoom technology. They can be applied as a series of questions.

**Does the product embed a Zoom meeting experience, or build its own video interface?** For an embedded Zoom meeting, the runbook's selection guardrail points to the Zoom Meeting SDK. For a fully custom video UX, it points to the Zoom Video SDK.

**Does the implementation produce `join_url` links?** The runbook has a wrong-path detector that separates SDK work from REST work. When an implementation yields `join_url` links instead of SDK join calls, the detector places it on the REST path.

**Does the code depend on `GET/POST /v2/meetings`?** The answer matters in combination with what was requested. If the user asked for an embedded in-app join experience and the code rests on those calls, the runbook classes the implementation as being on the wrong path. The verdict is tied to that request for an embedded join.

**Where is the signature generated?** Once the Meeting SDK is confirmed as the right tool, the runbook sets a rule for the signature used in the join. It is to be generated server-side with the SDK Secret, and the secret itself must never appear in browser code.